**The network fails before the Claude API responds**

Some failures have no HTTP status, because the network breaks before a response arrives. The Anthropic SDKs give this retryable case its own class. Ruby, TypeScript and Python raise `APIConnectionError`, and PHP throws `APIConnectionException`. Capitalization needs attention in the last two languages: uppercase "IO" belongs to C# (`AnthropicIOException`), and the mixed-case form belongs to Java (`AnthropicIoException`).